Ten minutes after an on-call engineer pulled her app's Google Cloud permissions, menu prices at a restaurant ordering platform were still changing. The agent responsible was running on Claude Managed Agents (beta) through Claude Models on Google Cloud (Anthropic managed), and she had assumed that cutting access would halt it.

Revoking Google Cloud access does not stop a session that is already running. The session must be stopped through Managed Agents itself, and the first step is a `user.interrupt` event sent by itself. The model response stops immediately, although a tool call in progress can complete first.

The session then goes `idle`, unless a workflow run keeps it `running`. An interrupt ends no workflow run, so she would also send a `user.message` asking the agent to stop any open ones. Once `idle`, the session can be archived or deleted. Prices already changed stay changed, because an interrupt undoes nothing.